A travel guide publisher needs thousands of destination pages refreshed. Each request shows Claude a photo, lets it search the web and asks it to think carefully. Assuming that cheaper bulk processing handles only plain text prompts, the developer runs these one by one overnight.

That workaround is unnecessary. The Message Batches API on Claude Platform, which processes Messages API requests asynchronously at 50 percent of standard prices, accepts almost any Messages request. Supported content includes vision, system messages, multi-turn conversations, extended thinking and tool use. All server tools work: web search, web fetch, code execution, MCP connectors, advisor and tool search. Resumable Messages, a beta feature for continuing a long response in a later request, can be batched, as can most beta features.

The publisher's requests combine vision, web search and extended thinking, all of which can go in a Message Batch.